An adapter author copies a training score out of `summary.json` onto a variant, builds the hillclimb report, and sees a different number than expected. The likely cause in the Claude API skill's tooling is that the same metric id also occurs in example `scores`, where per-row data wins and the variant's value is ignored. A figure such as `train_score` is shown through `variants[].metrics` only while it never appears in any row.